**Why mostly cached requests can be rejected with organization capacity left (Claude API)**

Requests that read mostly from the cache can be rejected in a Claude API workspace even though the organization's rate limit has not been used up. This can happen when the workspace has its own input-token limit of a type that includes cache reads in its count, since that limit is applied in addition to the organization's. The limiter type with this behavior is `input_tokens_per_minute`.